**Warning Claude about low memory in Claude Code**

On a Linux or WSL machine, you can have Claude Code tell Claude when available memory falls below a threshold. The warning arrives as a system reminder that reports the amount still available. To turn it on, set `CLAUDE_CODE_WARN_MEMORY_FREE_GIB` to the threshold as a whole number of GiB, for example `4`.

The `env` block of `settings.json` does not work for this variable, so define it in the launching environment:

```bash
export CLAUDE_CODE_WARN_MEMORY_FREE_GIB=4
```

A value of `0`, a value that isn't plain digits, or a missing variable leaves the warning off. It needs Claude Code v2.1.304 or later.